**Lesson: reading the addresses of Claude system cards and model cards**

Anthropic publishes detailed documentation of Claude models as system cards and model cards, and the addresses of these documents take several shapes. Knowing the shapes helps a developer recognize a mistyped link.

The plainest shape is the model name followed by `system-card`. Claude Mythos Preview, which has a card to itself, is an example: https://www.anthropic.com/claude-mythos-preview-system-card.

A second shape adds `/document/` after the host. The card that Claude Fable 5.2 and Claude Mythos 5.2 share, the Claude Fable 5.2 and Mythos 5.2 System Card, uses it: https://www.anthropic.com/document/claude-fable-5-2-mythos-5-2-system-card. Version 5.5 mixes both shapes across its three separate cards. Claude Haiku 5.5 is at https://www.anthropic.com/document/claude-haiku-5-5-system-card and Claude Sonnet 5.5 is at https://www.anthropic.com/document/claude-sonnet-5-5-system-card, while Claude Opus 5.5 is at https://www.anthropic.com/claude-opus-5-5-system-card with no `/document/` segment.

The third shape reverses the word order. The Claude Sonnet 3.7 System Card, which includes performance and safety details, has `3-7` ahead of `sonnet`: https://www.anthropic.com/claude-3-7-sonnet-system-card.

The fourth ends in `model-card`, matching a title that reads "Model Card" and not "System Card". Claude 3 models are covered at https://www.anthropic.com/claude-3-model-card, a document that includes the latest 3.5 addendum. Claude 2 models are covered at https://www.anthropic.com/claude-2-model-card.

The last shape carries no model name at all. The system card for Claude Haiku 3.5 and Claude Sonnet 3.5, one document for both, is a PDF on a different host: https://www-cdn.anthropic.com/c7822cdc35ad788ec87e14b3a9d45010f1f86c38.pdf.